**Q: My file is definitely UTF-8, and the line Claude is editing is plain English. Why does Claude Code still say `File is not valid UTF-8`? Shouldn't it only care about that line, or just fix the encoding?**

It does neither. Claude Code checks the file's bytes as a whole, so a single invalid byte sequence anywhere triggers the refusal, even in a file meant to be UTF-8 and even far from the edit.

The Edit, Write, and NotebookEdit tools write UTF-8, or UTF-16LE when it sits behind its byte-order mark, and they never convert a file's encoding on their own. When the check fails, nothing is written. Repair the invalid bytes, then ask Claude to make the edit again.